# Registering and attaching an Azure Key Vault key on Claude Platform

On Claude Platform, putting a customer-managed encryption key (CMEK) to use happens in two stages. An Organization Admin first adds the Azure Key Vault key, then attaches it to a workspace. Both stages take place on the Data retention page of the Claude Console, and the Admin API offers a scripted alternative.

The first stage begins under **Encryption keys**. When that part of the page is absent, choosing **Organization** in the dropdown menu at the top brings it into view. **Add key** opens a dialog box that asks for a **Display name** and a provider, here **Azure Key Vault**. After **Continue**, the dialog box shows an **Organization tag**, which the admin checks against the key. The admin then fills in **Vault URI**, **Key name**, and **Tenant ID**, enters nothing in **Client ID**, and clicks **Add**.

A check follows. Clicking **Verify** next to the key produces **Connected** on success or **Connection failed** otherwise.

For the second stage, the admin picks the workspace from the top dropdown menu, selects the key under **Encryption key**, and clicks **Save**. A checkbox confirms having read the CMEK documentation, and **Confirm** completes the change. The Console reports **Workspace settings updated.** After the key takes effect, Anthropic's calls to it appear in the cloud provider's audit log.

This attachment is permanent. The workspace's key can be neither removed nor replaced, and deleting the key leaves Anthropic unable to recover the data it protects.